A shopping assistant answers questions about stacking coupons, discounts and tax. Its developer has been hand-tuning a token allowance for reasoning on Claude Sonnet 4.6 and wants to stop maintaining that number.

The allowance is `budget_tokens`, part of extended thinking, which is deprecated on Claude Sonnet 4.6. Adaptive thinking replaces it: Claude thinks when the request calls for it, and an effort level governs the depth. Migrating a Messages API request takes three edits: remove `budget_tokens`, set the type to `"adaptive"`, and add `output_config.effort`. In the Python SDK, with `prompt` holding the shopper's question:

```python
# before
response = client.messages.create(
    model="claude-sonnet-4-6",
    max_tokens=16000,
    thinking={"type": "enabled", "budget_tokens": 10000},
    messages=[{"role": "user", "content": prompt}],
)

# after
response = client.messages.create(
    model="claude-sonnet-4-6",
    max_tokens=16000,
    thinking={"type": "adaptive"},
    output_config={"effort": "high"},
    messages=[{"role": "user", "content": prompt}],
)
```

The model, `max_tokens` and messages are the same in both calls.